**Q: In the Claude platform's beta Workspaces API, the concurrent-change error always names the human review setting, so I can hard-code that one value, right?**

No, your code should allow for more. The details object, `BetaWorkspaceChangedConcurrentlyErrorDetails`, has `error_code: "workspace_changed_concurrently"` and a `field` that names the request field whose change was refused. The documented value of `field` is `"inference_data_privacy.human_review"`, but other values may be returned.

```json
{
  "error_code": "workspace_changed_concurrently",
  "field": "inference_data_privacy.human_review"
}
```

The value of `field` is a name with no data of its own. The error comes with HTTP status 409 and means that another request changed the Workspace, so this request left the named setting as it is.